# Which Delete Skill Version Request Fits Your Platform

The Delete Skill Version call removes one version of a skill. Every form below uses `-X DELETE`, sends `anthropic-version: 2026-10-21`, and ends its URL with `/v1/skills/$SKILL_ID/versions/$VERSION`. The host and the credentials depend on where you reach Claude.

**Calling the Claude API directly?** Use `api.anthropic.com` and pass your API key as a bearer token.

```bash
curl https://api.anthropic.com/v1/skills/$SKILL_ID/versions/$VERSION \
    -X DELETE \
    -H 'anthropic-version: 2026-10-21' \
    -H "Authorization: Bearer $ANTHROPIC_API_KEY"
```

**On Claude Platform on AWS?** Sign the request with SigV4, the AWS request-signing scheme that curl applies through `--aws-sigv4`. Supply your AWS keys and session token, and name the workspace in a header.

```bash
curl https://aws-external-anthropic.$AWS_REGION.api.aws/v1/skills/$SKILL_ID/versions/$VERSION \
    -X DELETE \
    -H 'anthropic-version: 2026-10-21' \
    --aws-sigv4 "aws:amz:$AWS_REGION:aws-external-anthropic" \
    --user "$AWS_ACCESS_KEY_ID:$AWS_SECRET_ACCESS_KEY" \
    -H "x-amz-security-token: $AWS_SESSION_TOKEN" \
    -H "anthropic-workspace-id: $ANTHROPIC_AWS_WORKSPACE_ID"
```

**On Google Cloud (Anthropic managed)?** The project and workspace go into the URL, and the bearer token comes from gcloud.

```bash
curl https://claude.googleapis.com/v1/projects/$ANTHROPIC_GOOGLE_CLOUD_PROJECT/locations/global/workspaces/$ANTHROPIC_GOOGLE_CLOUD_WORKSPACE_ID/invoke/v1/skills/$SKILL_ID/versions/$VERSION \
    -X DELETE \
    -H 'anthropic-version: 2026-10-21' \
    -H "Authorization: Bearer $(gcloud auth application-default print-access-token)"
```

**On Microsoft Foundry?** The hostname starts with your resource name, the path starts with `/anthropic`, and the key goes in an `api-key` header.

```bash
curl https://$ANTHROPIC_FOUNDRY_RESOURCE.services.ai.azure.com/anthropic/v1/skills/$SKILL_ID/versions/$VERSION \
    -X DELETE \
    -H 'anthropic-version: 2026-10-21' \
    -H "api-key: $ANTHROPIC_FOUNDRY_API_KEY"
```

Of the four requests, the AWS one carries the workspace in a header, the Google Cloud one carries it in the path, and the direct and Foundry ones shown here name no workspace.